# Self-test: errors in Managed Agents sessions with async tools

These five questions cover Claude Managed Agents (beta, header `managed-agents-2026-04-01`), for sessions created with async tools.

**1. A monitor logs only the responses to API requests. Which errors does it miss?**
It misses those that occur while the session runs, because they appear as events on the session's stream. The other two stages are session creation and the rejection of a `user.message` event.

**2. An agent's model supports async tools, but a configuration override replaces it with a model that doesn't. Does creation succeed?**
No. The API checks the agent's model after overrides, so creation fails with `does not support async tools`.

**3. The advisor uses a model without async tool support. Does that cause the same error?**
No. The advisor's model is left out of the check.

**4. New sessions start failing because Anthropic has stopped offering async tools for them. What happens to a session created earlier with async tools?**
It keeps them.

**5. Two `user.message` requests are rejected. The first was sent at `requires_action` together with a `user.define_outcome` event. The second used a credential limited to one session. What fixes each?**
The first gets a 400, and the calls need answers before an outcome is defined. The second gets a 403 or a 400, as does a request with a credential that Anthropic issued to the agent's environment. The message should come from the developer's application instead.